**Can a plain Go func go straight into the `Tools` slice of the session tool runner for Claude Managed Agents? I assumed it would reflect on the signature.**

The slice holds `anthropic.BetaTool` values, so a bare function doesn't fit. Build each custom tool with `toolrunner.NewBetaToolFromJSONSchema` and put the resulting tool in the options of the runner, the Go SDK helper that executes allowed custom tool calls:

```go
anthropic.SessionToolRunnerOptions{
    Tools: []anthropic.BetaTool{runTests}, // from toolrunner.NewBetaToolFromJSONSchema
}
```

Pay attention to the name that you give the tool when you create it. It has to match the name of that tool on the agent, where the agent's tools are set. The Go variable can be called anything (`runTests` above), but the tool's own name must be the one the agent uses.